**Charting server health for an invoice agent**

The operator of an invoice-matching agent has been counting log lines with a script to guess how busy the server is. A Prometheus scraper already runs on the same machine, and she would prefer real metrics.

The server in self-hosted Claude Managed Agents, which you operate yourself, has a Prometheus metrics endpoint. It is off by default. To turn it on, set this environment variable:

```
OTEL_METRICS_EXPORTER=prometheus
```

With no address set, the endpoint listens on `localhost:9464`, which only the same machine can reach. That fits her local scraper.

The endpoint asks for no credential, so who can reach it depends on where it listens. On the default address, that means the local machine only. If she later makes it listen on an address that other machines can reach, those machines can read the metrics with nothing to present.